When an agent needs to save something to memory from inside a `limited` cloud sandbox in Claude Managed Agents (beta header `managed-agents-2026-04-01`), the Claude API route is closed. Requests to create, update or delete memories or memory stores already get 403 with any organization's key, and so do requests to archive a store or redact a memory version. Reading and writing files still works, as far as the store's access mode permits, in the memory stores mounted under `/mnt/memory/`.